**My integration test unlinks a customer, fires a billed request right away, and expects a refusal. It's flaky. Why?**

The test assumes an instant cutoff, and Linked billing (Claude Platform OAuth, in beta) doesn't provide one. New requests that bill the customer typically stop within about 10 seconds of the unlink, so a request sent immediately afterward can still go through. That timing is the same whether you or the customer did the unlinking. Have the test allow for the delay, and treat 10 seconds as typical, since it isn't a hard limit.

Requests already running at the moment of the unlink are a separate case. They run to completion, and the customer is billed for them.